Dynamic Client Registration (DCR) registers an OAuth client just in time, by sending its metadata to a register endpoint on the authorization server. SEP-991, the Model Context Protocol (MCP) proposal created 2025-07-07, listed three burdens that DCR places on servers. They have to manage unbounded databases, they have to handle expiration, and they have to trust metadata that the client asserts about itself.